An agent that must operate a desktop application narrows the list of four partner drivers to two. Browser Use's driver and Browserbase's Stagehand driver drop out, because both are built for the browser toolset. A desktop agent in Anthropic's Python or TypeScript SDK runs on the beta computer toolset instead, and the partner drivers for that one come from E2B and Daytona.